# Troubleshooting: Claude Code will not start or sign in

These entries cover the failures that appear between installing Claude Code in a terminal and reaching a working session.

**Symptom: "claude: command not found"**
The directory used by the native installer is missing from PATH. The binary lives at `~/.local/bin/claude` (on Windows, under `%USERPROFILE%\.local\bin`). Add the directory, for example with `export PATH="$PATH:$HOME/.local/bin"` in `~/.zshrc` or `~/.bashrc`, and restart the terminal.

**Symptom: the login browser opens on the wrong machine, or you are connected over SSH**
At the login prompt, press `c`. That copies the auth URL. Open the URL in a browser on your local machine, and paste the code that it gives you back into the terminal.

**Symptom: 400 "organization disabled" right after login, although you have access**
A leftover `ANTHROPIC_API_KEY` environment variable is taking precedence over your login. Unset the variable, delete it from your shell profile and restart. Run `/status` inside Claude Code to see which authentication is active.

**Symptom: 403 Forbidden after login**
Two causes are known. Usually your admin has not enabled Claude Code for your workspace yet. The other cause is a corporate proxy that interferes with the connection.

**Question: is my plan the problem?**
Claude Code comes with paid Claude plans and with Console (API) access. When you sign in with a work account, SSO is handled automatically.

The status code tells you where to look. A 400 "organization disabled" is fixed in your own shell environment, while a 403 leads to the workspace admin or the proxy.